**Q: For a training dashboard I need two dates per person: when they signed up for a Claude Academy course and when they earned the badge. Where are those?**

Both are fields of the `BetaAcademyEnrollment` object, returned by the Claude API's beta List Academy Enrollments endpoint (`GET /v1/organizations/academy/enrollments`). `created_at` records when the member first enrolled. `badge_issued_at` records when the member's badge for that course was issued, and it stays null while the member has no badge. Both use RFC 3339 timestamps:

```json
{
  "created_at": "2026-12-03T16:20:00Z",
  "badge_issued_at": "2026-12-08T18:04:10Z"
}
```

Your dashboard should handle the null case for members without a badge. Only Claude Enterprise organizations without HIPAA readiness enabled can use the endpoint; Claude Platform (Claude Console) organizations cannot.